**I expected a user ID back after inviting someone, but I got something starting with `invite_`. Did it go wrong?**

Nothing went wrong. The Claude API's Create Invite endpoint (POST `/v1/organizations/invites`) creates an invite, so the `id` in the response is the ID of the invite. The endpoint's example response includes these two fields:

```json
{
  "id": "invite_015gWxCN9Hfg2QhZwTK7Mdeu",
  "type": "invite"
}
```

The `type` field names the object type, and for invites it is always `"invite"`, which makes it the field to check when your code needs to recognize the object. The invited person is identified by the `email` field. A `user_id` can appear under `created_by`, but it belongs to the user who sent the invite.